**Can't I just use my last run's timestamp as the polling bound?**

*Overlapping windows feel wasteful. I set `updated_at.gte` to the exact time of my previous run against the Compliance API local session list. That's gap-free, right?*

No, it can lose sessions for good, with no error. On `GET /v1/compliance/apps/sessions/local` (Claude Enterprise only), `updated_at` is a lower bound. For a session still active at a page boundary or at the upper end of a `created_at` window, it can briefly trail the real last activity. A new Claude API call also needs a short processing delay before it is queryable.

Suppose a session's final call was still indexing when your previous run happened. That run missed it, and your next bound is already later than the call, so no subsequent run returns the session. Start each window a few minutes before the previous run's start time.